# Worked example: an organization left off allowedAdminConsoleOrgUUIDs

A company manages Claude Code through the Enterprise Admin Console. Its laptops have managed settings with deny rules, and `allowedAdminConsoleOrgUUIDs` lists only the console organization. The company also has a Claude Console organization whose server-managed settings (settings that it supplies to Claude Code) hold restrictions, allow rules, a hook, environment variables, a plugin, an MCP server, a model, and an OpenTelemetry collector. A developer who isn't signed in to the console organization uses the Claude Console organization's credentials on Claude Code 2.1.337.

**A script runs `claude -p`.** The Claude Console organization's restrictions take effect. Its hook, environment variables, plugin, and allow rules don't, and helpers wouldn't either. The Agent SDK and the VS Code extension treat the settings identically.

**The developer opens an interactive terminal session.** Here the Claude Console organization's settings take the place of the laptop's managed settings, deny rules and hooks included. Because the hook and environment variables need approval, Claude Code asks first, unless the developer accepted them earlier. Settings with nothing new to approve would apply without a question.

**Standard Claude Desktop 19.9903.0 or later starts a session.** The session receives the organization's restrictions, while the environment variables, collector, plugin, and model stay out.

**The MCP server** loads in none of these sessions.

On a Claude Code version before 2.1.337, the same server-managed settings would apply without these limits. The limits target organizations outside the list, so the admin who wants these settings to apply adds the Claude Console organization's ID to `allowedAdminConsoleOrgUUIDs`.